**Q: Drafting with the Clio plugin in Claude: which document types, and which export formats?**

The Clio plugin for Claude turns research into four kinds of draft: memos, letters, clauses and motions. Users revise a draft in conversation, and they can export it to Word or PDF. As an example, a lawyer who has finished researching an issue could ask for a memo, request changes in the same conversation, and then export the result to Word. The plugin's tool list includes `export_document`, `get_output_document` and `list_output_documents`. Drafting, like the plugin's other features, requires Clio Work, and availability depends on the user's plan.